**The Analyze hand-off**

The Analyze step of the `/claude-api hillclimb` loop is where train and test data are kept apart. When a change to the Claude-powered app is being proposed, only the files of the train cases are passed along. Transcripts of the held-out test cases are nonetheless written to `vN/traces/<id>_rep<k>.json` like all the others, because the report and the before/after pairs need them.